Giving each subsidiary its own key looked like a way to check for new events more often in a supermarket group's live activity ticker. Each scheduled poller caps itself at 300 requests per minute, and four of them run at once.

They poll the Activity Feed of Anthropic's Compliance API, and separate keys don't bring separate allowances. The limit of 600 requests per minute is one budget per parent organization, shared across every key under it and every `/v1/compliance/*` endpoint. Four pollers at 300 can total 1,200.

The developer should budget the aggregate rate, counting all keys, linked organizations and concurrent workers, to stay below the shared limit. Each poller also watches the `anthropic-ratelimit-requests-remaining` response header, which reports the budget left in the current window, and slows down as it falls instead of waiting for a 429.